When a customer of a tax-form walkthrough app reaches the summary step, the app needs Claude Opus 5.6 to write a much longer answer and to stop showing its reasoning. The developer had planned to start a fresh conversation for that step, afraid that new settings would spoil the reasoning already in the history.

A fresh start isn't needed for that reason. Claude Opus 5.6 has preserved thinking, so the Claude API runs a prefix check on each thinking block sent back, and that check compares only `system`, `tools`, and messages. Raising `max_tokens` or changing `thinking.display` on a later request doesn't make earlier thinking fail it. The same holds for `effort`, `tool_choice`, `metadata`, and `model`. The developer changes those parameters for the summary step, keeps `system`, `tools`, and earlier messages unchanged, and appends the new instruction as a new message at the end.